**Why does brokered sign-in for Claude Desktop on 3P need "public client flows" on our Entra app registration, and where is the switch?**

Token requests made through the OS identity broker (the operating system's Microsoft sign-in component) don't include a client secret, so Entra ID requires **Allow public client flows** to be **Yes**. Change it on the app registration that the feature signs in against. Open **Authentication**, go to the **Settings** tab, and find the control under **Web and SPA settings**. Older versions of the portal place it under **Advanced settings**. This change comes on top of whatever API permissions the feature itself needs; it doesn't replace them. The registration also needs the broker redirect URI for each platform you deploy to.